A hobbyist who organises an online chess club wants a small Linux program that signs in to Zoom and follows who is in the meeting. He has no plans to touch the audio or video itself and wonders which code files he must include.

The CMakeLists.txt template in the Meeting SDK Linux reference of the partner-built Zoom plugin (anthropics/knowledge-work-plugins) builds its demo executable from a main file and five event listeners:

```cmake
add_executable(meetingSDKDemo
    ${CMAKE_SOURCE_DIR}/meeting_sdk_demo.cpp
    ${CMAKE_SOURCE_DIR}/AuthServiceEventListener.cpp
    ${CMAKE_SOURCE_DIR}/MeetingServiceEventListener.cpp
    ${CMAKE_SOURCE_DIR}/MeetingReminderEventListener.cpp
    ${CMAKE_SOURCE_DIR}/MeetingParticipantsCtrlEventListener.cpp
    ${CMAKE_SOURCE_DIR}/MeetingRecordingCtrlEventListener.cpp
    # Raw data handlers (if needed)
    ${CMAKE_SOURCE_DIR}/ZoomSDKRenderer.cpp
    ${CMAKE_SOURCE_DIR}/ZoomSDKAudioRawData.cpp
    ${CMAKE_SOURCE_DIR}/ZoomSDKVideoSource.cpp
    ${CMAKE_SOURCE_DIR}/ZoomSDKVirtualAudioMicEvent.cpp
)
```

The listeners cover the auth service, meeting service, meeting reminder, participants control and recording control. The last four files are raw data handlers marked "if needed", so his Zoom Meeting SDK program can leave them out if it uses no raw data.